**Native scripts and cultural context**

Two of Anthropic's multilingual best practices for Claude concern native scripts and cultural context. The first is to submit text in the language's own writing system instead of a transliteration, which respells the words in another script, because the native form gives optimal results. The second is to take cultural and regional context into account, since effective communication often demands more than pure translation.